Reusing one specialist for many parallel jobs does not require listing it repeatedly. If a coordinator agent wants a test writer on each of six modules, it spawns that same agent six times, and every spawn runs in its own thread with its own conversation history. The ceiling on this kind of reuse is the 25 child threads a session may hold, counting idle ones. The separate limit of 20 applies to the entries in `subagents.predefined_agents`, the roster of a Claude Managed Agents multiagent session (beta), and says nothing about how often an entry is used.